`model` is the parameter of a `https://claude.ai/code/new` link that names the model for a new Claude Code session in the Claude mobile app. Its value is a model ID such as `claude-sonnet-5-5`. The session runs on that model, and the default model of whoever opens the link stays the same. It requires the Claude app for iOS version 1.261109 or later, or for Android version 1.261118 or later. The app ignores it in some cases, such as when the person's organization sets their model or their model picker doesn't offer the linked one.

```text
https://claude.ai/code/new?model=claude-sonnet-5-5
```